Twenty model IDs can back an agent session. Those with a version beginning with 4 are `claude-opus-4-8`, `claude-opus-4-7`, `claude-opus-4-6`, `claude-sonnet-4-6`, `claude-opus-4-5-20251101` and `claude-haiku-4-5-20251001`. Those with a version beginning with 5 are `claude-fable-5-2`, `claude-mythos-5-2`, `claude-fable-5-1`, `claude-mythos-5-1`, `claude-fable-5`, `claude-mythos-5`, `claude-opus-5-6`, `claude-opus-5-5`, `claude-opus-5`, `claude-sonnet-5-6`, `claude-sonnet-5-5`, `claude-sonnet-5` and `claude-haiku-5-5`. The remaining one is `claude-mythos-preview`. Together they make up the supported models for sessions in Claude Managed Agents, a beta feature.